An online auction house screens bidder questions with Claude. Its bill does not match what the developer scaled down from Anthropic's published moderation cost figures, and she also notices that the written reason in each verdict is discarded unread.

The mismatch is expected. Those figures are estimates based on one specific prompt, the batch processing prompt in Anthropic's content moderation guide, and actual costs might differ.

The unread reasons are a place to save. Removing the `explanation` field from the response format reduces output tokens even further, leaving a shorter format in the prompt:

```text
Respond with ONLY a JSON object, using the format below:
{
"violation": <Boolean field denoting whether the message should be moderated>,
"categories": [Comma-separated list of violated categories]
}
```

The `explanation` field is also how Anthropic's examples give users feedback on why a message was flagged, so the auction house should keep it if bidders are meant to see a reason.